**Argument order in nested beta resources (Anthropic Python SDK)**

`client.beta.sessions.threads.retrieve(thread_id, *, session_id)` shows the signature pattern for single items in the Anthropic Python SDK's nested beta resources: environment work items, session resources and session threads. The item's own ID comes first, and the ID of the parent session or environment follows the `*`, so it can be passed only by keyword. Methods that act on the whole collection, such as `client.beta.sessions.resources.list` and `client.beta.environments.work.poll`, put the parent ID in the first position.

```python
# client: Anthropic Python SDK client
client.beta.sessions.threads.retrieve(thread_id, session_id=session_id)
client.beta.sessions.resources.list(session_id)
client.beta.environments.work.poll(environment_id)
```